**Two connections compared: with and without `offline_access`**

Suppose an operator has two customers on Linked billing, the Claude Platform beta for billing Claude API requests to a customer's Claude organization. Each has a connection, the link between the organization and one of the operator's user profiles. Customer A approved `billing:attribution`. Customer B approved `billing:attribution offline_access`. The operator wants new tokens for both and sends each back to the approval page with unchanged scopes.

For A this works. The code exchange that follows the approval returns the connection ID that the operator already has, plus a fresh access token, which the operator saves.

For B it doesn't. The exchange answers `invalid_grant`, issues nothing new and leaves B's connection exactly as it was. New OAuth tokens for B come from a different route: unlink the customer, then have them link again.

A third case appears if either customer approves a different set of scopes, for instance if A adds `offline_access`. The exchange then ends the old connection and its OAuth tokens and builds a new connection with its own ID, so the operator must replace both stored values.

| Scopes held | Scopes approved | Result | Operator's action |
| --- | --- | --- | --- |
| `billing:attribution` | Same | Same ID, new access token | Save the token |
| `billing:attribution offline_access` | Same | `invalid_grant`, no change | Unlink and relink for new tokens |
| Either set | Different | New connection and ID | Save the ID and tokens |

The same action, a repeat approval, can therefore refresh, fail or replace. To predict the outcome, compare the connection's current scopes with the scopes being requested.